An architect planning a municipal parks reservation system has budgeted a week to write an adapter class. Its purpose is to let Claude plug into third-party .NET libraries that expect Microsoft's common chat interface.

That adapter already exists. The interface is `IChatClient`, from the `Microsoft.Extensions.AI.Abstractions` library, and the Anthropic C# SDK provides an implementation of it. Through this implementation, both `AnthropicClient` and `Anthropic.Services.IBetaService` can be used with other libraries that integrate with those core abstractions. One example is the MCP C# SDK (`ModelContextProtocol`): its tools can be used directly with an `AnthropicClient` exposed through `IChatClient`.

```csharp
using Anthropic;
using Microsoft.Extensions.AI;

AnthropicClient client = new();

IChatClient chatClient = client.AsIChatClient("claude-opus-5-6")
    .AsBuilder()
    .UseFunctionInvocation()
    .Build();
```

The parks team hands `chatClient` to the libraries that accept an `IChatClient` and removes the adapter from the plan.